A graduate student in economics has a loose worry about where a market is heading and would like to turn it into a properly worded question that can be forecast. She expects to rewrite it a few times first, and she asks whether the forecasting plugin she has seen for Claude has anything for questions still in draft form.

It does. Mantic's listing in the Claude marketplace includes six tools for drafting forecasting questions:

```
draft_questions
create_question_draft
get_question_draft
list_question_drafts
replace_question_draft
create_question_from_draft
```

Going by the names, `draft_questions` and `create_question_draft` concern producing drafts, `get_question_draft` and `list_question_drafts` concern looking them up, and `replace_question_draft` matches her plan to rewrite. The last one, `create_question_from_draft`, names the step from draft to question. She can add Mantic from its marketplace page with "Add to Claude".